For its staff console, a resume-free hiring quiz tool needs two things per user: a one-word state that gates access, and a detail panel saying what Anthropic did, why and until when.

A Claude API user profile, retrieved with `GET /v1/user_profiles/{id}`, supplies both. The panel comes from `enforcement_actions`, the list of open actions. Each has a `type` (`restriction` or `ban`), an `id`, a `reason`, an `opened_at` time and an `expires_at` time or `null`. The one-word state is `enforcement_status`: `banned` while a ban is open, `restricted` while any other action is open, and `unrestricted` when none is. Any other value is treated as `restricted`, as in this TypeScript function:

```typescript
function gate(status: string) {
  return status === "banned" || status === "unrestricted" ? status : "restricted";
}
```

Responses omit both fields when the `anthropic-beta` header has `user-profiles-2026-09-04` or an earlier user profiles beta.